`revoked_by_admin` and `revoked_by_app_owner` are two example values of `last_revoked_reason.type`, a field that `GET /v1/user_profiles/{id}` returns for a `disconnected` profile in Claude Platform OAuth linked billing (beta). The first means a member of the customer's organization with the Admin or Billing role unlinked your app. The second means your organization or your back end unlinked the customer. They are examples only, so other reasons can appear. A companion field, `last_revoked_at`, gives the time the last connection ended.